**Streaming an MCP result as it comes in?**

*Claude Managed Agents, event deltas on. The agent's text types out live, but MCP results and tool calls never do. Which setting am I missing?*

There is no such setting. Event deltas, which are in beta, preview assistant text and nothing from the tool side: tool use, tool results, and MCP results are never previewed.

A second boundary applies to threads. Each connection previews only the one thread it is reading. The session-level stream, `GET /v1/sessions/{session_id}/events/stream`, previews the primary thread. In a multiagent session, a subagent's text is previewed on that subagent's own stream, `GET /v1/sessions/{session_id}/threads/{thread_id}/stream`, so open that stream with `event_deltas[]` if you want to watch it being written.